Append new turns and never alter old ones, or remove the `thinking` blocks starting at the turn that was edited. Those are the choices when the Claude API can't discard mismatched blocks on a client's behalf yet still checks the ones already present for earlier edits. In one observation, such an edited history sent with the beta header alone came back listing `thinking_mismatch_allowed`. The configuration in question is Claude Haiku 5.5 with `thinking: {"type": "disabled"}`, where `drop_block` is unavailable and the prefix check continues to apply.